Check 3b of the `modernize-preflight` command in the code-modernization plugin for Claude Code is an escalating smoke test, run on the actual code. Level 1 applies to any stack and syntax-compiles one representative file, with commands such as:

```
cobc -fsyntax-only
javac
gcc -fsyntax-only
```

This catches missing copybooks and includes, dialect flags, and fixed versus free format. Level 2 applies to any stack with a build system: Claude restores and builds one whole small project the way CI does. The second level exists because a one-file compile misses private feeds, code generation, shared props and pinned SDKs.